Every Claude call at a subtitle-generation service writes a row to a home-made table: who triggered it, which key it used, how many tokens it consumed. The table exists only so that a manager can see which batch job or staff member spent what, and it misses calls made outside the main codebase.

The Usage and Cost Analytics API, launched in beta on October 29, 2026 for Claude Console and Claude Enterprise organizations, covers this need. It exposed two endpoints:

```
/v1/organizations/analytics/usage
/v1/organizations/analytics/cost
```

They report token usage and cost, and results can be grouped by the user or service account behind each request, which is the attribution the table was built for. Model, workspace and API key were also among the dimensions for filtering and grouping. Requests need the `analytics-usage-cost-2026-08-24` beta header.